**Rate limits and ramp limit for Claude Opus 5.6**

Rate limits for Claude Opus 5.6 on the Claude API are shared with Claude Opus 5.5, and the sharing extends to any custom limits you have. The ramp limit is the exception, because Claude Opus 5.6 has one of its own. For that reason, shift heavy traffic onto the model gradually instead of all at once.